**`enable_lid: true` in a Zoom RTMS transcript handshake**

`enable_lid` is the boolean Language Identification switch in a Zoom RTMS transcript media handshake. With the value `true`, RTMS can automatically switch languages while it transcribes. Leaving the field out of the handshake has the same effect as setting it to `true`. This behavior is recorded in the RTMS data types reference of the Zoom plugin's rtms skill, in Anthropic's knowledge-work-plugins repository.

```
enable_lid: true
```